Links sent to a user for image approval should be ones that keep working. According to the QuickDesign skill (anthropics/claude-plugins-community), R2, `library.quickdesign.io` and `ext.quickdesign.io` addresses are stable, never expire and route via the QuickDesign CDN, so it ranks them above temporary provider links from `tempfile.aiquickdraw.com` or `fal.media`. Until storage upload completes, Claude falls back to the provider link; after that, the R2 address is found in the QuickDesign CLI's `storage_urls[0]`.